Finding good sub-transaction rollup rules in TRES Finance starts from the transactions themselves: group sub-transactions by wallet, asset, platform and direction, look for discriminating filters, and test every candidate on real transactions before anything is created. In the TRES Finance plugin for Claude Code, this work belongs to the `tres-rollup-rules` skill. Candidates pass through the `tres-rollup-review` gate, appear in an HTML report with a numbered proposal table, and become rules only once approved. Created rules are open-ended by default. The same skill can list or delete rollup rules via the TRES MCP GraphQL API.